`default_headers`, passed to `Anthropic` in the Claude Python SDK, can set the `anthropic-workspace-id` header once so that every request from that client sends it:

```python
workspace_client = Anthropic(
    default_headers={"anthropic-workspace-id": "wrkspc_01AbCdEfGhJkLmNpQrStUvWx"},
)
```

This suits a Developer API key scoped to the organization, which must name a workspace on each Claude API request. Admin API requests refuse the header, so keep it off those.